# Troubleshooting Claude Tag in a Slack channel

**A model I use in Claude Code isn't offered for Claude Tag.** This can be expected behavior. The Claude Tag picker starts from the models your organization allows for Claude Code and drops those Claude Tag doesn't support. The **Model** setting determines what new sessions in a scope (a channel, a workspace, or the organization) start on; it appears in the **Model** row of the main Claude Tag admin page and on each workspace and channel page.

**I can't edit the channel's instructions.** The **Configure** link in the footer of any Claude reply in a channel lets channel members change that channel's instructions and whether Claude answers without an @-mention. An admin may have restricted editing. Channel managers can change these settings for the channels assigned to them.

**I want to change the channel's default model, repositories, connections, or plugins.** On the Configure page, those four belong to channel managers, and only for their assigned channels.

**Claude doesn't respond, or can't search a channel.** Ask an admin to check workspace pairing and restrictions at `claude.ai/admin-settings/claude-tag`. Those settings decide which Slack workspaces are paired, whether DMs are allowed, how guest channels behave, which channels Claude can search, who can invoke Claude, whether Claude is on in each scope, and each scope's **Claude Tag version**. In some Team plan organizations, one on-or-off switch takes the place of the per-scope settings.